A head of privacy recalls that an earlier screening marked a new data activity as high risk. Now the contract for it is under review, and he fears the rating could slide to green without anyone noticing. The dpa-review skill in the privacy-legal plugin of anthropics/claude-for-legal guards against this. It tells Claude to carry severity from the upstream output as a floor, following the cross-skill severity floor rule in the `## Shared guardrails` section of `~/.claude/plugins/config/claude-for-legal/privacy-legal/CLAUDE.md`. A processing activity that the `use-case-triage` result rated 🔴 cannot be quietly downgraded to 🟢 in the review of the Data Processing Agreement. A demotion remains possible, but any demotion has to be stated and explained.